# Making and managing designs and decks in Claude Desktop on 3P

Design and Slides are two features of Claude Desktop on third-party (3P). A user describes a design, such as a wireframe, or a slide deck, Claude produces it as an artifact, and the user edits that artifact directly. Where the organization provides design systems, Claude follows their brand and style templates. A user has the features only after an administrator turns them on, since they are off by default, and only on Claude Desktop 4.16336.0 or later.

## Starting one

Both features work in Unified Claude, which is on by default. On the home screen, the user types `/design` or `/slides` in the message box and adds a description:

```text
/design a wireframe for a recipe search page
```

From version 20.3155.0, the two commands are also available in a Code session that runs on the user's own computer, and the design or deck opens next to the session. Three kinds of Code session lack Claude's design and deck tools: those that run over SSH, those that run in WSL, and those that start through a launcher. On versions earlier than 20.3155.0, no Code session has the tools.

## Finding, exporting, copying and deleting

The **Artifacts** entry in the sidebar lists every design and deck that the user has. Exporting and copying begin with opening the item. **Export** exports it, and a click on the item's name leads to **Duplicate**, which makes a copy. Deleting happens in the list itself: the user right-clicks the item and clicks **Delete**.